`/cim`, the Investment Banking plugin command in Anthropic's anthropics/financial-services repository that drafts a Confidential Information Memorandum (CIM), gives Claude a rule for each way it can be invoked:

```
If a company name is provided, use it. Otherwise ask the user for the target company and available source materials.
```

With a name supplied, Claude is told to proceed with that company. Without one, it is told to request two things: which company is the target, and what source materials are available.